The largest `updated_at` read so far is the value a polling job for Anthropic's Safety Cases API (beta, part of the Compliance API) saves between runs. The first run has nothing saved and leaves `updated_at[gte]` out. Every later run sends the saved value as `updated_at[gte]`. Results overlap: they include Safety Cases slightly older than the time sent, and a case comes back when it closes or gets a Safety Notice, a message from Anthropic. The job therefore updates its copies by `id`. Running it regularly lets the team respond promptly.